Star catalogs are big, and an astronomy club's observing-planner agent calls a tool that returns every object visible on a given night, often several hundred thousand characters. The developer starts sketching code to slice each result into pages and hand them over one at a time.

Claude Managed Agents already deals with oversized results. When a tool returns more than 100,000 characters (roughly 25,000 tokens), the agent isn't given the whole output. It is automatically offloaded to a file in the sandbox, and the agent receives a truncated preview together with the file path. Nothing is discarded: the agent can open that path with `read`, the built-in tool in `agent_toolset_20260401` that reads files from the local filesystem, to get the full content.

This applies to MCP (Model Context Protocol) tools and built-in agent tools alike, with no configuration.